Kenji's fitness coaching app has video calls built on Zoom's Video SDK, and the signing code he copied from a meeting project looks for a field that his payloads lack. The Zoom plugin's RTMS webhooks reference, in Anthropic's knowledge-work-plugins repository, explains the difference: Video SDK payloads use `session_id` instead of `meeting_uuid`. Zoom sends `session.rtms_started` when the RTMS stream is ready for a Video SDK session:

```json
{
  "event": "session.rtms_started",
  "payload": {
    "account_id": "account_id",
    "object": {
      "session_id": "session_id",
      "rtms_stream_id": "stream_id",
      "server_urls": "wss://rtms-sjc1.zoom.us/...",
      "signature": "auth_signature"
    }
  }
}
```

The swap applies to signing as well. The HMAC signature must use `session_id` in place of `meeting_uuid`, so Kenji changes both the field he reads from the payload and the value that goes into the signature.